**Q: The `anthropic-version` header is how you set the Messages API version everywhere, right? I'm porting our client to Google-managed Google Cloud.**

Google Cloud (Google managed) is the exception. Its example for the beta Create a Message endpoint sends no `anthropic-version` header and puts the version in the JSON body:

```json
"anthropic_version": "2026-10-21"
```

The body field is spelled with an underscore, while the header name has a hyphen. The examples for Claude Platform on AWS, Google Cloud (Anthropic managed) and Microsoft Foundry all use the header form, `anthropic-version: 2026-10-21`. To match the Google-managed example, remove that header from your client and add `anthropic_version` at the top level of the body, next to `max_tokens` and `messages`.